**Q: Older code of ours checks whether `apiKeySource` equals `"oauth"` or `"user"`. It compiles against the TypeScript Agent SDK, but those branches never run. Why?**

Claude Code doesn't report those values. The `ApiKeySource` type, which describes where a session's API key came from, keeps `user`, `project`, `org`, `temporary` and `oauth` so that older code still compiles. A passing type check therefore doesn't mean the value will appear on the `SDKSystemMessage` init message.

Rewrite the checks against the four values Claude Code does report: `ANTHROPIC_API_KEY`, `apiKeyHelper`, `/login managed key` and `none`. The type lists these four in Agent SDK v0.3.234 and later. A session that authenticates without an API key, such as through a claude.ai login, reports `none`.